Self-started review is a behavior of Claude Sonnet 5.5 at `xhigh` and `max` effort. Once the assigned task is complete, the model can open its own rounds of review and verification, sometimes handing them to subagents when the harness makes subagents available. It can also apply related fixes that it noticed while working. All of this adds time and tokens. The behavior is rare at `high` effort or below, so routine work belongs at those levels.